The scope `read:compliance_activities` is one of two that let a Compliance Access Key read Security posture activities, the Activity Feed entries about attestation changes on the Security posture page. The other is `read:org_audit`, and a key needs only one of them. A scope alone is not sufficient: Anthropic's Compliance API has to be enabled, and the key has to cover the organization whose activities are being read.